`$OUTPUT_DIR` is the directory that the `k12-lesson-plan-creation` skill in anthropics/k12-teacher-skills tells Claude to render into directly when it produces Word documents:

```bash
bash scripts/render_all.sh lesson.json "$OUTPUT_DIR"
```

Everything the script writes there is to stay in place, including the `.html` and `lesson.json` working files. The teacher only sees the Word documents, but later revision turns re-render from those working files.